Reviewers of a gardening app's weekly plant-care notes say the text reads like a telegram since the switch to Claude Fable 5.2. The system prompt still holds a rule written for an older model: "one instruction per sentence, in 20 words or fewer." The developer is about to add a paragraph asking for clearer writing on top of it.

The old rule needs attention first. Claude Fable 5.2 follows writing style rules closely, so a hard limit like this one can make its prose choppy.

Go through the style rules and remove the ones you no longer need. Then add the new system prompt text about clear reports, such as Anthropic's suggested "Communicating clearly" section, which asks for self-contained messages in plain words. Make the prompt change in new conversations only, because a resumed conversation with a changed `system` can fail with a 400 error.